A hobbyist on a Max plan set up an isolated VM so Claude can build a prototype with hardly any approval requests. A friend on her company's Team plan wants to try the same, and they ask how each of them unlocks it in the Claude Desktop app.

The mode they want is Bypass permissions (`bypassPermissions`) in the **Code** tab, Claude Code's home in Claude Desktop, and it skips most permission prompts. Who enables it depends on the plan:

* **Pro, Max, and Ultra:** the user turns on "Allow bypass permissions mode" in **Settings > Code** or **Settings > Claude Code**. The hobbyist can do this himself.
* **Team and Enterprise:** organization policy controls it, so the friend's access depends on her company's policy.

Both of them should use the mode only in sandboxed containers or VMs.